A researcher who wants data analyzed without writing the code personally can have Claude write and run that code in a chat, then explore what comes out in interactive viewers. The roles are split: Claude produces and executes the analysis, and the person examines the results. The plugins and viewers behind this way of working are what Claude Science adds to Claude.